**Code review question. Our streaming client dispatches tools once it sees the stop reason `tool_use`. Is that check enough on its own for strict tools?**

It is half of the check. When you stream a Claude API response with strict tools (tools defined with `strict: true`), run the calls only if two things are true together: the stream ended with a `message_stop` event, and the stop reason is `tool_use`.

Anything else means you hold back. After a different stop reason, such as `max_tokens` or `schema_enforcement_failed`, or after an `error` event, the last call might be incomplete. That caution extends to `tool_use` blocks that already closed with `content_block_stop`: in those situations a closed block isn't safe to run either. Collect the calls while streaming, and dispatch them only after `message_stop` has arrived and the stop reason is confirmed.